**`tools.memory_toolset_20261030` in `anthropic_beta_bedrock_agent`**

`tools.memory_toolset_20261030` is the memory toolset exposed by the `anthropic_beta_bedrock_agent` data source, which reads a Managed Agents agent on Amazon Bedrock. The data source belongs to the Anthropic Terraform provider (`anthropics/anthropic`), which is in public beta and may have breaking changes. The toolset has two attributes, and both are read-only: `configs`, an Attributes List, and `default_config`, of type Attributes.

```text
tools.memory_toolset_20261030.configs          (Attributes List)
tools.memory_toolset_20261030.default_config   (Attributes)
```